Marta sells handmade ceramics through an online shop built on BigCommerce, and although visitors arrive every day, few of them buy. She wants to know where the shop is losing money before she changes anything.

A plugin listed in the Claude marketplace, BigCommerce Sales & CRO - Automations.app, is meant for this question. According to its listing, it audits a BigCommerce store URL to find what is costing the store sales. CRO stands for conversion rate optimization, the work of turning more visitors into buyers.

The audit starts from the store's URL, so Marta gives the plugin her shop's web address. It suits her case because the plugin is aimed at BigCommerce, the platform that her shop runs on.